**Q: We plan to build the agent first and ask for data and system access once it works. That keeps things fastest, right?**

Anthropic's article "Don't let infrastructure slow down your agent build" argues the opposite: requesting dependencies early accelerates the development life cycle. Each requirement, such as expert knowledge, production data or access to internal systems, often depends on another team, and that creates organizational delays. The delays accumulate and ultimately add months to the overall time to bring an agent to production.

The article, dated December 14, 2026, describes the main pieces of infrastructure an enterprise needs and how teams can gather them, so that they don't discover what's missing on the first eval run.